Fatima administers developer laptops at a logistics company. One shared Claude Code plugin has stopped moving forward on several machines, although its maintainer keeps shipping releases and auto-update is running.

The cause can be version constraints from other plugins. A plugin can declare another plugin as a dependency and restrict it to a semantic-version range such as `~2.1` or `~3.0`. When the ranges that the installed plugins set on a shared dependency don't overlap, no version can satisfy them all. Auto-update then leaves the dependency at its current version.

To find the plugin responsible, Fatima opens `/plugin` in Claude Code and goes to the **Errors** tab, which shows an entry naming the constraining plugin. With that name she can ask its author to test against the newer release and publish a version with a wider constraint.